**Is it safe to assume everything I manage with the Anthropic Terraform provider is guarded against accidental deletion?**

Not everything. The `deletion_protection` setting is on by default, but some resource types in the beta `anthropics/anthropic` provider don't have it, so look up each type on the Terraform Registry and on the provider's behavior page.

Where a resource is protected, destroying it fails, and so does replacing it. To go ahead on purpose, run a separate apply that turns protection off, then run the destroy or the replacement.

If you are operating Terraform for someone else, show them the plan first. Apply, destroy or turn protection off only once they agree.